"Claude for the financial industry" is a guide from Anthropic, and its product overview says that Claude shows up to work in two forms. The first form is the set of products that teams use directly, such as Claude Chat, Claude Cowork, Claude Code and the Microsoft 365 add-ins. The second form is the Claude Platform, which is meant for firms building and running their own applications and agents.